Three AWS credential values go into the sample curl call for List Memory Versions, a beta Claude API endpoint on Amazon Bedrock. The access key ID and the secret access key are passed through `--user "$AWS_ACCESS_KEY_ID:$AWS_SECRET_ACCESS_KEY"` for AWS Signature Version 4 signing. The third value, the session token, travels separately as a request header:

```bash
-H "x-amz-security-token: $AWS_SESSION_TOKEN"
```

So the place for an AWS session token in this request is the `x-amz-security-token` header, used alongside the signing options.